Gabriel, a junior developer, wrote code that reads only the first item of Claude's reply and expects a function request there. It finds a sentence of explanation instead.

A Claude API response that stops with `tool_use` can hold a text block together with a tool use block, the request to run a tool. In the Claude Cookbook's traditional tool calling baseline, `claude-sonnet-4-6` returned two blocks in its first response. The first was a short text saying it would start by getting the list of engineering team members. The second called `get_team_members` with input `{"department": "engineering"}`, an ID starting with `toolu_`, and a caller displayed as "model (direct)".

Gabriel's Anthropic Python SDK code should filter by type:

```python
for block in response.content:
    if isinstance(block, (BetaToolUseBlock, ToolUseBlock)):
        print(block.name, block.input, block.id)
```